**Regenerating `report.html` each round in `/claude-api hillclimb`**

`/claude-api hillclimb` is the claude-api skill's loop for improving a Claude-powered app against a fixed eval. Every round, it rebuilds an HTML report by running a report builder on the flow directory, `.claude/hillclimb/<flow>/`. When `shared/evals/report/build-report.mjs` (the full viewer) is on disk, that script runs. Otherwise `shared/evals/report/build-report-lite.mjs` takes its place. Both paths are resolved from the skill's base directory, and either `node` or `bun` can execute the script.

```bash
node shared/evals/report/build-report.mjs .claude/hillclimb/<flow>/
```